A batch that has ended is not a batch in which everything succeeded. Individual Claude requests may also have errored, been canceled or expired, so a Go summary of a Message Batches API run needs four tallies.

```go
switch result.Result.AsAny().(type) {
case anthropic.MessageBatchSucceededResult:
    succeeded++
case anthropic.MessageBatchErroredResult:
    errored++
case anthropic.MessageBatchCanceledResult:
    canceled++
case anthropic.MessageBatchExpiredResult:
    expired++
}
```

The Go SDK distinguishes these outcomes through a type switch on `result.Result.AsAny()`, applied to each result read from `client.Messages.Batches.ResultsStreaming`.